The Bundle error group of the Claude Tag API consists of four codes: `bundle_on_call`, `bundle_attachment_not_supported`, `cmek_operation_unsupported` and `cmek_not_ruled_out`. Each has status `400`. They answer requests that try to change a Bundle's instructions, repositories, plugins, credentials or domain entries. The code appears in `error.details.error_code`. The API is in beta, and only Claude Enterprise organizations have access to it.